**I assumed the Claude SDK scrubs file paths from exceptions before Claude sees them. Is that true for my desktop driver?**

It isn't. The beta computer toolset in the Python and TypeScript SDKs (`BetaAbstractComputerToolset20260801`) doesn't hide local paths in a tool's error text, nor in the text that a tool returns. Claude reads both kinds of text, cut at 4,096 characters.

To control what Claude reads, catch exceptions inside your tool methods and replace them with a `ToolError` that carries wording you chose. You raise it in Python and throw it in TypeScript. Review the text your tools return on success as well, since any path in it reaches Claude too.